A junior advisor hears that his firm is evaluating AI tools and worries that the aim is to cut staff. He looks for what another advice firm has said on the question.

A quote from Ritholtz in Anthropic's announcement of Claude for Financial Advisors, originally published September 14, 2026, addresses it: "Nobody at Ritholtz is going to be replaced by a chatbot." In Ritholtz's view, the math of the business is "hours, not headcount." An advisor has a finite number of hours, and most were going to prep and paperwork instead of clients.

Ritholtz said that Claude for Financial Advisors, a suite of connectors and workflow skills, can move that busy work forward across the systems the firm already uses, with the advisor staying in the loop on anything that reaches the client. The statement is Ritholtz's, about its own firm, which expects faster responses and more focused attention for clients.